Kofi maintains an MCP client that runs both on field technicians' phones and on a depot machine with an unreliable connection. The phones should wake up rarely, while the depot machine should notice a dropped connection quickly. One hard-coded keep-alive timing serves neither.

For push streams, the MCP Events extension (SEP-3415, created 2026-10-05) has a heartbeat, a periodic message whose interval is suggested by the client and granted by the server. Kofi can suggest a longer interval from the phones and a shorter one from the depot, but the server's answer is authoritative, so the client works with what is granted. Webhook TTLs use the same suggest-and-grant pattern.

A fixed interval was rejected because each side has constraints that the other cannot see. Servers want to bound the work spent on idle streams, and either side may sit behind an intermediary that closes idle connections.